# How to get OTLP export working with the Anthropic TypeScript SDK

Moving a TypeScript application from console spans to an OTLP exporter, which sends OpenTelemetry spans to an observability platform, can hit a version conflict. These steps resolve it and verify the result.

## Fix the import error

Importing `@opentelemetry/exporter-trace-otlp-http` may fail with "Named export 'SeverityNumber' not found". Starting at version 0.300.0, the exporter needs a newer `@opentelemetry/api` than `@opentelemetry/sdk-trace-node` allows. Pick one remedy.

To stay on `@opentelemetry/sdk-trace-node`, pin an earlier exporter:

```bash
npm install @opentelemetry/exporter-trace-otlp-http@"<0.300"
```

To use the latest exporter, replace `@opentelemetry/sdk-trace-node` with these packages and set up your tracer provider with them:

```bash
npm install @opentelemetry/api @opentelemetry/sdk-trace @opentelemetry/context-async-hooks @opentelemetry/core
```

## Confirm that SDK spans arrive

The tracer provider is the object that creates spans and passes them to the exporter. If the Anthropic SDK produces no spans, three things deserve a look. The provider must be registered ahead of the first call. The SDK should be current, through `npm install @anthropic-ai/sdk@latest`. The `ANTHROPIC_OPEN_TELEMETRY` environment variable must not be `false`.

## Confirm that `user.id` arrives

Applications that identify end users send a `user.id` entry as baggage, the key-value pairs in the W3C `baggage` header, and it appears on Claude API spans. When it is missing in TypeScript, register both the W3C baggage propagator and a context manager with OpenTelemetry. Other SDKs need the baggage propagator as well, except C#. Check that the ID has no email address in it. For an organization with a HIPAA or FERPA data-handling restriction with Anthropic, the API doesn't set `user.id`.